**Q: As I remember it, only `Edit` deny rules stop Claude Code from modifying files, and `Read` rules are just about reading. Still accurate?**

That describes versions before v2.1.208, when only an `Edit` deny rule blocked edits. The behavior has changed twice:

* Before v2.1.208, a `Read` deny rule didn't block edits.
* From v2.1.208 until v2.1.228, a `Read` deny rule blocked the Edit tool but not Write.
* From v2.1.228 on, it blocks both Edit and Write on matching paths, including creating a new file.

On current versions, the refusal reads "File is covered by a Read deny rule in your permission settings and cannot be edited", or "cannot be written" for Write. NotebookEdit remains outside `Read` deny rules and takes an `Edit` deny rule to block.